Update API Key, a beta endpoint of the Claude API, is called from curl as shown below. The request goes to `api.anthropic.com`, authenticates with an `Authorization: Bearer` header, and sends a JSON body, here an empty object. `$API_KEY_ID` holds the ID of the key being updated, and `$ANTHROPIC_API_KEY` holds the credential that authenticates the call.

```bash
curl https://api.anthropic.com/v1/organizations/api_keys/$API_KEY_ID \
    -H 'Content-Type: application/json' \
    -H 'anthropic-version: 2026-10-21' \
    -H "Authorization: Bearer $ANTHROPIC_API_KEY" \
    -d '{}'
```